To settle what it will deliver next and agree on priorities and scope, a team can work through five stages. It first reviews the previous sprint's shipped, carried-over and cut work, then names this sprint's most important goals. Next it gauges capacity with PTO (paid time off), on-call duty and meetings taken into account, picks backlog items that match that capacity and those priorities, and finally flags cross-team or external dependencies. This sequence is the sprint / iteration planning format in the stakeholder-update skill from Anthropic's product-management plugin.